`betaZodTool()` carries the "recommended" label among the Anthropic TypeScript SDK's ways of defining a tool for the tool runner. The tool runner is a beta feature that runs tools for Claude and handles the request/response cycle. With this helper, a tool definition is type-safe and its input gets Zod validation. The project's Zod version must be at least 3.25.0.

```typescript
import { betaZodTool } from "@anthropic-ai/sdk/helpers/beta/zod";
import { z } from "zod";
```